`cell-counting/REC/2024/09/cell-counting.schema.json` is the Allotrope Simple Model (ASM) schema for cell counting, as listed in the schema overview of the instrument-data-to-allotrope skill in Anthropic's bio-research plugin. Five key fields are named for it. `viable-cell-density` is expressed in cells/mL and `viability` as a percentage, and the other three are `total-cell-count`, `dead-cell-count` and `cell-diameter-distribution-datum`.